**Q: Strange bug. My skill's instructions say purchases over $5,000 need approval. When I run it in Claude Code with a slash and type some words after it, the "$5" part turns into one of my words. What's happening?**

Claude Code can read the `$5` in `$5,000` as an argument placeholder, a slot filled with text typed after the skill is selected. This affects dollar amounts below the frontmatter in the skill's `SKILL.md`. Claude Desktop on third-party (3P) can do the same thing.

After someone picks the skill with `/`, either at the Claude Code prompt or in the app's message box, a word they type can take the place of `$5`. To prevent it, write `\$5,000` (never in the `description`) or `USD 5,000`.